Requests travel through a Google Cloud project, yet Anthropic runs the API behind Claude Models on Google Cloud (Anthropic managed). Support for Claude itself follows the same line. If a call comes back with an API error, if traffic hits a rate limit, or if you have a question about one of the models, Google Cloud Support is not the channel for it. All three topics concern Claude itself, so they go to Anthropic Support, which you can reach through https://support.claude.com/en/articles/9015913-how-to-get-support.